While building a supplier research agent for a furniture importer, a developer finds code samples with three different date suffixes on the tool that lets Claude look things up online. It is unclear which one to paste in.

The Claude web search tool exists in three versions, selected by the `type` value in the Messages API tool definition:

* `web_search_20250305` performs basic web search.
* `web_search_20260209` adds dynamic filtering, in which Claude writes and runs code to trim results before they enter the context window.
* `web_search_20260318` adds response inclusion control for agentic workflows.

Dynamic filtering works in `web_search_20260209` and later, so the newest version has it too. It requires Claude 4.6 or later models, or Claude Mythos Preview. A search-heavy agent on `claude-opus-5-6` can use this JSON definition:

```json
{"type": "web_search_20260318", "name": "web_search"}
```